**`toolset_name` on a `tool_result` block (Claude Messages API)**

`toolset_name` is an optional string (or null) on a `tool_result` block. For a result that answers a toolset member, meaning a tool that belongs to a toolset family, it names the toolset family of the paired `tool_use` block. The value is 1 to 64 characters long and must match `^[a-zA-Z0-9_-]+$`, which permits letters, digits, underscores and hyphens. The name below is a placeholder:

```json
{
  "type": "tool_result",
  "tool_use_id": "toolu_07",
  "content": "OK",
  "toolset_name": "example_toolset"
}
```